**Q: Our Entra policy only lets compliant devices in. Which sign-in method should I choose for Claude Desktop on 3P?**

Choose the OS identity broker, the operating system's built-in Microsoft sign-in component. It's the most reliable flow for Microsoft Entra Conditional Access policies that require a compliant device, a managed device, or token protection. Those policies evaluate a device identity claim, and the broker always carries it, so it satisfies them on any supported device without depending on how a browser is configured.

Brokered sign-in is available on Windows and macOS, while Linux has no broker. The device must still be marked compliant as your policy requires. For Foundry, gateway, Amazon Bedrock, Workforce Identity, and managed MCP servers, the broker works only with commercial and Microsoft 365 GCC tenants.